**Audit trail in the Decision & Notification subskill**

The Decision & Notification subskill of the Prior Authorization Review skill, in Anthropic's anthropics/healthcare GitHub repository, asks Claude for a complete audit trail: "Document everything for defensibility". Claude is told not to skip documenting the decision rationale, to include policy references, and to document confidence and quality metrics. The template for the decision record, `waypoints/decision.json`, has a block for the rationale:

```json
"rationale": {
  "summary": "...",
  "supporting_facts": ["...", "..."],
  "policy_basis": "..."
}
```